Accuracy up from 18% to 97%, an 86% drop in the cost of validating and enriching a lead, and processing in under a minute per lead: Cox Communications reported these figures in a June 29, 2026 Anthropic case study. They came from a validation pipeline in which Claude researches and verifies every sales lead. Cox built it on The Cube, its AI-curated data architecture, to fix lead lists that had been unreliable and expensive to build.